**Fable in the Claude Code `/model` picker**

The `/model` picker in Claude Code lists a Fable model on the Anthropic API unless `availableModels` or organization model restrictions exclude it. A separate case applies when the organization can't use Fable at all, for example under zero data retention: the Fable row remains in the picker, grayed out, with a note explaining why it is unavailable.